A banner that begins **Anthropic has provided default seat tiers** can appear in the Claude for government organization admin portal. It means Anthropic has set up a self-managed seat tier, a bundle of model access and spend limits that the organization can edit, for the organization to review. Click **Review seat tiers**. Then either adjust the tier in the **Edit** form and click **Save**, or click **Keep these values**.